A hotel chain's booking-assistant team is connecting its agents to the corporate model proxy, and the proxy's owner asks how the agents' server will prove who it is. On a self-hosted Claude Managed Agents server with `inference.provider: gateway`, the answer goes in `inference.credentials.supplier`, a required setting with no default that says where the model gateway's credential comes from.

Three values exist:

* `env` uses one long-lived key.
* `oauth_exchange` uses short-lived tokens.
* `azure` uses Microsoft Entra ID tokens issued to the server's own Azure identity.

If the proxy's owner hands out a static key, the team picks `env`. If the proxy wants tokens that expire quickly, `oauth_exchange` fits. A proxy that accepts Entra ID tokens for the server's Azure identity calls for `azure`. The environment variable for the setting is `CMA_INFERENCE__CREDENTIALS__SUPPLIER`.